The missing-variable warning is what Claude Code reports for an MCP (Model Context Protocol) server whose `.mcp.json` entry references an environment variable that is unset and has no default. It appears for that server in the output of `claude mcp list`. Two fixes exist: set the variable, or add a `:-default` fallback to the reference so that the server starts with the intended value. No such warning is given for certain credential variables, such as `ANTHROPIC_API_KEY`, in a remote server's `url` and `headers`, because those read as empty.